A Terraform apply for a customer-held Enterprise Frontier Safeguards (EFS) bucket on Amazon S3 can halt with a message that the AWS provider's region is not the one passed as a variable. No resource has been touched at that point. Which region to retry with depends on history: a repeat apply uses the earlier region, a first apply follows the Claude Console's command, and us-east-1 is Anthropic's recommendation when no such command exists. Both settings must agree:

```bash
AWS_REGION=us-east-1 terraform apply -var "bucket_name=<bucket name>" \
  -var "organization_id=<organization id>" -var "region=us-east-1"
```

The check behind the halt is the bucket's precondition comparing `local.provider_region` with `var.region`.